**My sync script for Claude Managed Agents sessions stops when a response has fewer items than I asked for. Is that the right end condition?**

Check the cursor instead. In Claude Managed Agents (beta), `GET /v1/sessions` delivers results one page at a time, and the `limit` query parameter sets the page size. Every response carries `next_page`, a cursor that you send back as the `page` parameter to get the following page. The documented signal that nothing remains is a `next_page` of `null`, which the Python SDK shows as `None`:

```python
page = client.beta.sessions.list(limit=10, agent_id=agent.id)
while True:
    for listed_session in page.data:
        print(listed_session.id)
    if page.next_page is None:
        break
    page = client.beta.sessions.list(
        limit=10, agent_id=agent.id, page=page.next_page
    )
```